Who installs a new release of the Claude Managed Agents server when it runs in your cloud account or data center? You do, for every release. You also keep that server, its database, and your sandboxes (the isolated workspaces for an agent's tools) running and secured. These duties come with self-hosted Claude Managed Agents, the option in which you host the service in addition to the sandboxes.